**Model families under `thinking-display-updates-2026-08-18`**

The beta header `thinking-display-updates-2026-08-18` is attached to the quiet-agent reminder pattern, which asks Claude for an update after several silent tool-calling steps. Its supported models span four families:

- Fable: `claude-fable-5-2`, `claude-fable-5-1`, `claude-fable-5`
- Mythos: `claude-mythos-5-2`, `claude-mythos-5-1`
- Opus: `claude-opus-5-6`, `claude-opus-5-5`
- Sonnet: `claude-sonnet-5-6`, `claude-sonnet-5-5`

The pattern is eligible for zero data retention (ZDR), with the exception that restrictions apply to Covered Models.